Yusuf's marketplace received a plugin with several megabytes of reference text. He wanted to know whether the automated review would still cover it, and how far he could trust a pass.

In the scan-plugins action (anthropics/claude-plugins-community), a plugin with more than 1.5 MB of text is sent to Claude in up to 40 parts of at most 1 MB each. Every file is in at least one part. The list of files, along with the manifests, hooks and MCP configuration at their usual paths, is included in all parts. The plugin passes only if every part does. There is a limit Yusuf should keep in mind: each part is judged by itself, so a problem that shows only in two files placed in different parts can be missed.